**MCP tunnel setup in Claude Enterprise fails with 403, and on another host the tunnel client logs `HTTP 403 Forbidden`. Firewall is open. What should I check?**

Check whether your organization has a Claude IP allowlist. When one exists, it applies to both kinds of MCP tunnel token: connect tokens and setup tokens. A missing address produces the symptoms you describe, with setup failing with 403 or the tunnel client logging `HTTP 403 Forbidden`. The fix is to add the egress address of each cluster, host, or forward proxy that the tunnel stack's traffic leaves from. Adding addresses is a job for an Owner, meaning someone with the Owner or Primary Owner role, so send that person the full list of egress addresses.